**Confirming agent registration without calling the Anthropic API**

Checking that an agent's id and class are registered in Anthropic's copilot-kit-ag-ui demo takes one request and no API call, so it works on a server booted with placeholder credentials. The request returns the list of registered agents. The demo, a CopilotKit chat front end for a Claude Managed Agent in the claude-quickstarts repository, exposes that list at `GET /api/copilotkit/info`, one of the wiring probes in its `verify` skill.